**Q: If several MCP interceptors apply to the same operation, is anyone specifying what order they run in? What else is the spec supposed to settle?**

Ordering is explicitly in scope. The MCP Interceptors Working Group charter (2026-04-21) lists priority-based chain ordering as part of its specification work, along with a trust-boundary-aware execution model and audit mode semantics. These come on top of the two interceptor types (validators, which return pass/fail decisions, and mutators, which transform context payloads) and the lifecycle event hooks for Model Context Protocol (MCP) operations such as tool calls and resource reads. The work is to be delivered as SEPs, the MCP specification proposals. The charter listed SEP-1763, the interceptors proposal, in Draft status, so these behaviors were not yet accepted specification on that date.